Hana, a chemistry-curious nursing student, now has a tidy typed copy of her neighbor's rice recipe, which Claude made from a photo of the handwritten card. She follows it faithfully but has no idea why the vegetables go in one after another or why the dry rice hits the pan first.

A follow-up message in the same Claude conversation turns the recipe into a cooking lesson, since Claude can explain the reasoning and science behind cooking steps. Hana writes: "Give me a more detailed walkthrough of the entire recipe. Explain the technique behind the sofrito base—why does the order of adding vegetables matter? What's happening chemically when I brown the rice first?" The explanation helps her understand what is actually happening in the pan.